One delegation level is the limit on multi-agent delegation that Anthropic's `anthropics/financial-services` repository states in its managed-agent README: "An orchestrator can call workers; workers cannot call further subagents." In the `gl-reconciler` template, for example, the orchestrating agent can call reader, critic and resolver, while none of those three can delegate onward. The README marks the feature as a research preview. In Claude Managed Agents it is configured through the `callable_agents` field.